`thinking_tokens`, nested under `usage.output_tokens_details` in the Messages API response, reported how many of the billed output tokens were extended thinking. It was added on May 27, 2026 and required no beta header. Streaming clients had one condition to account for: the breakdown was present only on the final `message_delta` event. The full path of the field is `usage.output_tokens_details.thinking_tokens`.